Weekend shift notes pile up at a veterinary clinic, and the developer of its Ruby scheduling app has begun sketching raw HTTP requests to get Claude to condense them. Hand-building those requests is unnecessary. Anthropic publishes a Ruby SDK, the `anthropic` gem, which gives a Ruby program convenient access to the Claude API.

Check the interpreter first. The Anthropic Ruby SDK requires Ruby 3.2.0 or higher, so an app still on an older release has to upgrade before adopting it. Any application at 3.2.0 or later qualifies.

Installation goes through Bundler. From the project directory, run:

```bash
bundle add anthropic
```

That command adds the gem to the application's `Gemfile`. From there the scheduling app can create an `Anthropic::Client` and send the shift notes to Claude through the SDK's methods.